A set-top box maker distributes video code and knows that only its private patent deal keeps the distribution from infringing. The code's source is not publicly available, and the release manager asks what the company must do.

Under section 11 of the GNU General Public License v3.0, reproduced for FFmpeg 7.0.2 in anthropics/skills' THIRD_PARTY_NOTICES.md, this is conveying while "knowingly relying" on a patent license: actual knowledge that, without it, conveying or a recipient's use in a country would infringe identifiable patents there believed valid.

If the Corresponding Source is not available for anyone to copy, free of charge and under the License, through a publicly available network server or other readily accessible means, the company must choose. It can (1) make the Corresponding Source so available, (2) give up the patent license's benefit for this work, or (3) extend it to downstream recipients, consistently with the License.